At each Kubernetes login to HashiCorp Vault, a self-hosted Claude Managed Agents server presents a service account token, read by default from `/var/run/secrets/kubernetes.io/serviceaccount/token`. A different path goes in `secret_store.kubernetes.service_account_token_file`. The place where Vault mounts the login method is taken to be `kubernetes` unless `secret_store.kubernetes.mount_path` says otherwise. The one value with no default is the Vault role, which you bind to the server's service account and must name in `secret_store.kubernetes.role`. All of this takes effect under `secret_store.type: hashicorp_vault`, with neither `token_file` nor `approle` set alongside it.